Deciding where a private equity firm's operating partners should spend their time on AI is the question behind one skill in Claude's Private Equity plugin. Quarterly updates and financials from multiple portfolio companies go in, the portfolio is scanned for its highest-leverage AI opportunities, and a ranking of where to deploy operating-partner time comes out. The skill is called `ai-readiness`.